**Why a Python MCP project needs Node.js 22.19**

Node.js at version 22.19 or newer is a prerequisite for one step in developing a Model Context Protocol (MCP) server in Python: testing the server in the browser. A developer should have that version available, along with the activated Python environment, before running `mcp dev mcp_server.py`. The tool with this dependency is the MCP Inspector, the built-in server debugger of the Python MCP SDK.